Predictable spend regardless of pause frequency showed up in one column of Anthropic's 20-issue triage results. Claude Fable 5.2 stayed between $2.61 USD (a 6-minute wait on each turn) and $2.82 USD (10% of turns paused), with $2.66 for uninterrupted sessions. Claude Fable 5.1 ranged from $2.96 USD (10% paused) to $3.09 USD (uninterrupted), with $3.01 when each turn waited 6 minutes. That steady column was the 1-hour prompt cache on the Claude API.